The roll-forward skill in the month-end-closer plugin of anthropics/financial-services produces two things. One is the roll-forward table, which carries a "ties to" column citing the general ledger (GL) query or document behind every line. The other is a foot check, a test of whether the lines add up to the ending balance, which reports pass or fail along with the unexplained delta if there is one.